**Worked example: defining a `list_users` tool in MCP**

A developer wants a Model Context Protocol (MCP) server, on the 2026-07-28 schema, to offer a tool that returns all users as structured data.

```json
{
  "name": "list_users",
  "title": "User List",
  "description": "Returns a list of all users",
  "inputSchema": { "type": "object", "properties": {} },
  "outputSchema": {
    "type": "array",
    "items": {
      "type": "object",
      "properties": {
        "id": { "type": "string", "description": "User ID" },
        "name": { "type": "string", "description": "User name" },
        "email": { "type": "string", "description": "User email" }
      },
      "required": ["id", "name", "email"]
    }
  }
}
```

**Output.** `outputSchema` is optional. It describes the structure of what comes back in the `structuredContent` field of a `CallToolResult`. Any valid JSON Schema 2020-12 is accepted there, which is why the root can be `"type": "array"` with an object schema under `items`. `inputSchema` has no such freedom and keeps an object root.

**Guidance for the model.** The sentence in `description` is readable by people, and a client can use it to help the language model understand what the tool offers, much like a hint. The field is optional.

**Label.** A client displays "User List", since `title` comes first in the display order. Had the developer omitted it, `annotations.title` would be next, and `list_users` would be shown only if that were absent too. This middle step is particular to `Tool`; the general MCP rule goes from `title` straight to `name`.

**Icon.** The developer could add sized images in the optional `icons` array. PNG or JPEG is the dependable choice, because every client that renders icons MUST support `image/png` and `image/jpeg` (and `image/jpg`). Support for `image/webp` and `image/svg+xml` is only a SHOULD, and SVG calls for security precautions.